Hana read the findings from a review of her signup form and one looked wrong. Claude Code's `/code-review`, which checks a change in a clean context without the session's history, said that her `isValidEmail` function didn't trim spaces. She could see a call to `trim()` on line 4.

A reviewer reading code cold can miss things, so a finding that seems off calls for a question before any fix. The method is to quote the finding back to Claude and ask it to check again:

```
You reported that isValidEmail doesn't trim spaces, but line 4 calls trim(). Check again and tell me whether the finding stands.
```

The prompt repeats the claim, points to the line that seems to contradict it, and asks Claude for a verdict on the finding.